**Our code changes for the Claude Haiku 3 to Claude Haiku 5.5 move are finished. A teammate wants to spend another day on the prompts. Is that necessary?**

Your teammate is right to plan for it. Claude 4 and later models, a group that includes Claude Haiku 5.5, have a more concise, direct communication style, and they need explicit direction. Prompts written for Claude Haiku 3 or Claude Haiku 3.5 should therefore be reviewed during the migration. Look for places where a prompt leaves something implied, and state it outright: if you want a detailed explanation, ask for one. Prompting also carries more of the load on Claude Haiku 5.5, because Messages API requests to it should omit `temperature`, `top_p`, and `top_k` and guide behavior through the prompt instead.